When Claude drafts goals, a plan, a pitch, a proposal or an email, the content may depend on choices or assumptions it made about the user's situation, and that dependence is a reason to add follow-up questions at the end. The reason disappears if the substance came from the user and Claude merely reshaped or reformatted it. Closing questions are also called for after Claude interprets data or research for someone, and after a multi-step analysis whose conclusion would change if an early assumption proved wrong. These cases are set out in discernment-nudge, one of the skills in Anthropic's anthropics/skills GitHub repository.